The test of a public library's Claude-powered reading recommender has finished, and the branch coordinator asks in chat, "Just tell me the average." The developer intends to paste it now and inspect the table later, before the formal report goes out.

A number in chat needs the same check as a number in a report. When `/claude-api build-eval` is used to build an eval (inputs, a runner and a grader for a Claude app), results are sanity-checked before any figure is presented, whether in chat, in `metrics.md` or in `report.html`.

The check has two parts and covers every metric on every row. The value must be present, and it must be plausible. If the developer finds an empty `usage` or a `latency_s` of `0.0` on some row, the step is to stop and not present the average.